**Q: What must never be dropped when compacting a Claude conversation?**

The session memory prompt in the Claude Cookbook recipe "Session memory compaction" answers this with a `<preserve-rules>` block. The prompt asks Claude to compress a conversation into a structured summary, and this block names six things to keep whenever they are present:

```
<preserve-rules>
Always preserve when present:
- Exact identifiers (IDs, paths, URLs, keys, names)
- Error messages verbatim
- User corrections and negative feedback
- Specific values, formulas, or configurations
- Technical constraints or requirements discovered
- The precise state of any in-progress work
</preserve-rules>
```

Error messages are retained word for word, identifiers stay exact, and negative feedback counts alongside explicit corrections.